Month-end close is near, and a senior accountant faces a stack of mismatches between the general ledger, the subledgers and the bank statements, each needing a category and a note for the reviewer. Alice Fong's May 2026 article describes how Anthropic's accounting team uses Claude Cowork for this work. It handles GL-to-subledger (general ledger to subledger) and bank reconciliations, with the breaks, or unmatched items, classified and reviewer commentary drafted as a first pass. Flux analysis, which examines changes in account balances, runs on all three financial statements. Fong adds that anyone on the team can ask Claude a question in Slack and get a sourced answer.